`add-guard-protection` is a skill in the Arcjet plugin for Claude, and the marketplace listing marks it as deprecated. Its job is to add Arcjet Guard protection to AI agent tool calls, background jobs, queue workers and other non-HTTP code paths. The listing's notice for it reads "Deprecated: use the `arcjet` skill instead," which makes `arcjet` the skill to pick in its place.